**How do I tell Claude what my Java tool class is for, and what each field means?**

*I'm new to tool use with the Anthropic Java SDK. My tool is a class, but I can't see where the explanatory text goes.*

Two Jackson annotations carry that text into the JSON schema that the Anthropic Java SDK derives from your class. Put `@JsonClassDescription` on the class to describe when and how to use the tool. Put `@JsonPropertyDescription` on a field to give that one parameter a detailed description.

```java
import com.fasterxml.jackson.annotation.JsonClassDescription;
import com.fasterxml.jackson.annotation.JsonPropertyDescription;

@JsonClassDescription("Get the weather in a given location")
static class GetWeather {

    @JsonPropertyDescription("The city and state, e.g. San Francisco, CA")
    public String location;
}
```

You then register the class with `addTool(GetWeather.class)` on the builder of the beta `MessageCreateParams` class, from `com.anthropic.models.beta.messages`.